**I saved a diff that Claude proposed in VS Code and it wasn't accepted. Why not?**

Claude Code 2.1.331 changed this in the VS Code extension. Saving a proposed diff accepts it only after you have clicked or typed in the proposed side, which is the right-hand one. A notification tells you when a save is refused, or when closing with Save applies nothing.

Diffs that come from a terminal session behave differently now too. They open without moving your keyboard focus, and beside a file with unsaved changes. To answer one, click Accept or respond in the terminal.